Hosting bills are what a guitar teacher wants to avoid as she prepares her chord progression app for iPhone. She has no server, and she knows a secret baked into the app could be pulled out. App Attest authentication in Claude for Foundation Models (a Swift package in beta, for the OS 27 betas) removes both the embedded key and the proxy. Each installation proves to Anthropic, through Apple's App Attest service, that it is a genuine build and receives a short-lived token.

```swift
ClaudeLanguageModel(
  name: .sonnet5,
  auth: .appAttest(clientID: "clid_...")
)
```

The client ID comes from an app integration she creates in the Claude Console. Two limits apply. The app has to send its requests to the Claude API at `api.anthropic.com`, so she leaves `baseURL` at its default. It also has to run on a physical device: the Simulator and hardware without a Secure Enclave can't attest.